Homeowners using a solar installer's quote explainer should see the answer unfold rather than land whole. The backend uses the Python SDK for Claude Managed Agents, and the developer has started assembling a stream URL by hand because a name with square brackets cannot be a Python keyword argument.

Hand-building the URL is unnecessary. Live previews, which deliver assistant text while the model is still generating, are enabled over HTTP by the `event_deltas[]` query parameter. The Python SDK exposes that parameter as a list argument called `event_deltas` on its beta sessions client:

```python
stream = client.beta.sessions.events.stream(
    session_id=session.id,
    event_deltas=["agent.message"],
)
```

This connection now receives an `event_start` and then `event_delta` events with incremental text, ahead of the buffered `agent.message`, which remains the authoritative version. The list accepts `agent.message` and `agent.thinking`, and any other value returns a 400. The setting applies only to the stream opened by this call.